**Comparison: built-in features and Solutions Guide patterns in Claude Code Action**

The README of anthropics/claude-code-action lists two different things: features of Claude Code Action itself, and ready-to-use automation patterns collected in its Solutions Guide. Setting them side by side shows how they relate.

| Area | Feature of the action | Related Solutions Guide patterns |
|---|---|---|
| Review | Analyzes pull request (PR) changes and suggests improvements | Automatic PR code review; path-specific reviews on critical file changes; external contributor reviews; custom review checklists; OWASP-aligned security-focused reviews |
| Progress | Checkboxes that update dynamically as Claude completes tasks | DIY progress tracking, which creates tracking comments in automation mode |

The guide has three more patterns. Scheduled maintenance performs automated repository health checks, issue triage and labeling categorizes issues automatically, and documentation sync keeps docs updated with code changes.

Other features describe what the action can do in general. Claude can answer questions on programming, code and architecture, and it can implement work ranging from simple fixes and refactoring to new features. The action integrates with GitHub comments and PR reviews. For complex automations, structured outputs supply validated JSON results that automatically become GitHub Action outputs.

The two lists differ in what a reader gets from them. A feature entry is a short statement of a capability. A Solutions Guide entry comes with complete working examples, configuration details and expected outcomes.